**`built_in_roles_included` on `mcp_server_managed_auth_updated`**

`built_in_roles_included` is an optional boolean (or null) on the `mcp_server_managed_auth_updated` activity in the Claude Compliance API feed (`GET /v1/compliance/activities`). It says whether, after the change, an MCP server's enterprise managed authorization (auto-connect) extends to members who hold one of the organization's built-in roles, such as User, Admin or Owner, rather than a custom role. Those members are reached in addition to members whose custom role grants it. The field is reported on every change, independent of how built-in role access is configured.